No surcharge is added when a Claude model declines a request, and none is added for sending the request to a second model afterward. Any amount owed is worked out from the normal prices of whichever model handled the attempt, exactly as for an answered request. Some declines are not billed at all. Claude Platform calls the decline a refusal and the second attempt a fallback, and the pricing rules for both are the same on the Claude API, Amazon Bedrock, Microsoft Foundry and every other platform.